**Bulky results piling up across a long Claude agent loop**

An agent that runs for many turns can carry a growing pile of large results in its context. If that material is no longer needed and the loop is truly long, shrinking it saves money. The server-side ways to do so on the Claude API are context editing and compaction. Pruning from the client at natural boundaries is another route, though it is gated wherever the model runs the preserved-thinking check, since editing earlier turns there invalidates subsequent thinking.